When you have the `id` of a ClaudeTag Slack channel and want to read or change it, the endpoint is /v1/organizations/claude_tag/slack_channels/{id}. Reading is a GET and changing is a POST, and either way the result type is `*anthropic.BetaClaudeTagSlackChannel`. The Anthropic Go SDK wraps the two requests as `Get` and `Update` on its beta service `client.Beta.Organization.ClaudeTag.SlackChannels`.

```go
// getParams: anthropic.BetaOrganizationClaudeTagSlackChannelGetParams
channel, err := client.Beta.Organization.ClaudeTag.SlackChannels.Get(ctx, id, getParams)

// updateParams: anthropic.BetaOrganizationClaudeTagSlackChannelUpdateParams
updated, err := client.Beta.Organization.ClaudeTag.SlackChannels.Update(ctx, id, updateParams)
```